Sensor readings from commercial greenhouses flow into a Kubernetes cluster that a two-person agritech team installed and operates themselves. One pod turns those readings into daily growing advice with Claude. Each time the team redeploys, someone checks that a copied credential made it into the pod, and they wonder whether the cluster could vouch for the pod directly.

It can. Workloads in self-managed Kubernetes clusters can authenticate to the Claude API through Workload Identity Federation (WIF), the Claude Platform feature that accepts short-lived identity tokens from your own identity provider. In this case the identity token is a projected service account token, which is native to the cluster.

The team follows the Kubernetes route for WIF, described in Anthropic's guide "Use WIF with Kubernetes", and the advice pod authenticates with its projected service account token.